`ReferenceError: __dirname is not defined` appears at runtime when a Claude API TypeScript script uses `__dirname` while running as an ES module. ES modules define neither `__dirname` nor `__filename`. If the goal is a path relative to the script, `path.join(__dirname, ...)` must go, and the directory is derived from `import.meta.url` instead. The variable `here` then takes the place of `__dirname` when paths are joined.

```typescript
const here = path.dirname(fileURLToPath(import.meta.url));
const imageData = fs.readFileSync(path.join(here, "image.png")).toString("base64");
```